**Q: I'm implementing `server/discover` on my MCP server. What should the reply contain?**

Here is an example response for Model Context Protocol (MCP) version `2026-07-28`:

```json
{
  "jsonrpc": "2.0",
  "id": 1,
  "result": {
    "resultType": "complete",
    "supportedVersions": ["2026-07-28"],
    "capabilities": {
      "tools": {
        "listChanged": true
      },
      "resources": {}
    },
    "_meta": {
      "io.modelcontextprotocol/serverInfo": {
        "name": "example-server",
        "version": "1.0.0"
      }
    },
    "ttlMs": 3600000,
    "cacheScope": "public"
  }
}
```

The result is marked `"resultType": "complete"`. `supportedVersions` lists the protocol versions that the server accepts, and `capabilities` declares what it supports, in this case tools with change notifications, plus resources. The server's `name` and `version` go in `_meta` under `io.modelcontextprotocol/serverInfo`. The last two fields concern caching: `ttlMs` is a freshness hint in milliseconds (3600000 is one hour), and `cacheScope` indicates who may reuse the response.